The answers from Dmitri's document assistant read well, yet his colleagues in the logistics team say they never quite contain what the handbook says. The symptom matches a failure seen in basic retrieval augmented generation (RAG), where Claude answers from retrieved documents. In the recorded run of the Claude Cookbook RAG guide (July 2, 2024), the basic pipeline with Claude 3 Haiku sometimes gave plausible general advice instead of the specific documented facts.

On a question about evaluating a classification system, it listed F1 score, consistency, structure, speed and bias/fairness. The reference answer named 95th percentile response time and average cost per classification, and the Claude 3.5 Sonnet judge marked the reply incorrect. Dmitri can catch such answers by judging them against references. The guide's later techniques, summary indexing and re-ranking with Claude, raised end-to-end accuracy from 71% to 81% in that run.